**Halfway through a listing I want bigger pages. What can I alter without breaking the cursor?** *Claude Managed Agents, calling the list endpoints directly.*

You can change `limit` and the filters between paginated requests; you can't change `order`. In Managed Agents (beta), the `page` query parameter takes an opaque cursor from an earlier response, either a `next_page` or a `prev_page` value. That cursor encodes the `order` (`asc` or `desc`, on endpoints that support sorting) of the request that produced it. For a cursor that came from an `order=desc` request:

```
?order=desc&limit=50&page=<cursor>   accepted, new limit
?order=asc&limit=20&page=<cursor>    400, order differs
```

To sort the other way, begin a new listing with no `page` value and use the cursors that it returns.